Only three URL schemes, `http:`, `https:` and `mailto:`, may pass when an untrusted link is placed in an `href` or `src` attribute of a Claude for Legal HTML dashboard, and the scheme has to be checked first. Strings from outside the session also stay out of `<script>` blocks, and the inline JavaScript that sorts and filters the table writes cells with `textContent` and never with `innerHTML`. These safeguards appear in `references/dashboard-template.md`, Anthropic's dashboard template for Claude for Legal.